A finance analyst, a marketer, and an HR specialist each hold expertise, context, and judgment of their own, and results from an AI assistant are best when they contribute all three. The same holds in sales, legal, and research work. This reflects the design of Anthropic's Claude, which is meant to collaborate with people in these roles and not to replace them.